**What happens when Claude reaches for an unlisted skill in the Claude Agent SDK**

If your Claude Agent SDK code limits Claude to certain Agent Skills (`SKILL.md` files on disk) by passing names in the `skills` option, Claude may still attempt one that you left out. The attempt is answered with a notice that the skill isn't allowed. To resolve it, either put the skill's name in the list or send a prompt of the form `/<name>` to dispatch it directly. The text to look for in the Skill tool's response is:

```text
Skill <name> is not in this session's skills allowlist
```